**I'm assuming Claude's creative-tool connectors all do the same job, just pointed at different apps. Is that right?**

No, they don't share one fixed function. Claude's connectors for Ableton, Adobe for creativity, Affinity by Canva, Autodesk Fusion, Blender, Resolume Arena and Wire, SketchUp, and Splice each link Claude to a creative product, and what each one does depends on that tool. The Splice connector, for example, searches a catalog of royalty-free samples. With the Autodesk Fusion connector and a Fusion subscription, you create and modify 3D models in conversation. Blender's connector offers a natural-language way into Blender's Python API and documentation.